Bruno wants a checklist to appear whenever Claude Code stops to ask him a question. His 20-line version displays in the Desktop app, but in the terminal the question shows up with nothing above it.

The checklist comes from a mod, a plugin with event hooks that can draw elements above the question dialog. All mods' elements there share one row limit: 12 rows in the terminal, and 48 in the Desktop app or the VS Code extension. Rows are counted at a 40-column width. Over the limit, the dialog appears without the elements.

Twenty rows fit within 48 but exceed 12. Bruno should shorten the checklist to 12 rows or fewer as measured at 40 columns, and leave room if another mod draws in the same place.